On a Windows machine, code that relies on an `ant` CLI sign-in to call the Claude API must run in the same place as that sign-in. When `ant auth login` was run in Windows Subsystem for Linux (WSL), the program belongs in WSL too, because that is where it finds the credentials. Getting `ant` onto Windows in the first place works through WSL, with `curl -fsSL https://platform.claude.com/install/ant.sh | sh`.